The coordinator agent in the Deal Desk workshop (Claude Managed Agents) starts at v1 with no sub-agent roster and gains the roster at v2. Because the workshop's sessions always pick up the latest agent version, any new session created once v2 exists has the sub-agents available. The step that attaches the roster and produces v2 is running `./bin/enable-multiagent.sh`.